For compatibility in an iOS app built on the Zoom Meeting SDK, one recommended practice is to pin the SDK package to an exact release. That recommendation comes from the iOS versioning and compatibility reference in the Meeting SDK skill of the partner-built Zoom plugin for Claude, published in the anthropics/knowledge-work-plugins repository. It heads the reference's list of three compatibility practices, and the other two cover checks to run when upgrading.